# A note to a new teammate about conversation history

You asked why our Python client for `claude-opus-5-6` never tidies old turns before resending them. Prompt caching on the Claude API needs the start of each prompt to be byte-for-byte identical to a recent request, and we use cache diagnostics to watch for breaks. Our loop has this shape:

```python
import anthropic

client = anthropic.Anthropic()
SYSTEM = "You answer questions about a product manual. <document>...</document>"
messages = []
prev_id = None

for question in ["How do I pair it?", "How do I reset it?"]:
    messages.append({"role": "user", "content": question})
    response = client.beta.messages.create(
        model="claude-opus-5-6",
        max_tokens=1024,
        cache_control={"type": "ephemeral"},
        system=SYSTEM,
        messages=messages,
        diagnostics={"previous_message_id": prev_id},
    )
    messages.append({"role": "assistant", "content": response.content})
    prev_id = response.id
```

The initial `None` opts in when there is nothing to compare yet. Reassigning `prev_id` at the bottom means each call is measured against the most recent response.

Notice that `messages` only grows. If you rewrite, move or delete an earlier entry while the model, system prompt and tools stay the same, `cache_miss_reason.type` comes back as `messages_changed`. People typically trigger it by truncating or editing the history, or by serializing assistant turns and `tool_result` blocks in a different way on resend. That is why the loop appends `response.content` untouched, and why tool results also go back verbatim.

One caveat for very long sessions: the comparison has a horizon, and a divergence beyond it is reported as `unavailable`, meaning that no diagnostic information could be supplied. The request itself is still processed normally. Should `unavailable` persist, work through the manual troubleshooting checks for prompt caching.